A junior associate has three jobs on one matter this afternoon. He needs to check what a letter says, save a new memo, and shift a misfiled contract to where it belongs. His firm stores all of this in LawY, and he wonders whether a connection to Claude only lets him look at files or also lets him change them.

The LawY plugin in the Claude marketplace covers all three jobs. It works through the LawY MCP server, which lets users read, write and move documents within their LawY matters from Claude. Reading handles the letter, writing handles the memo, and moving handles the contract. The server's tools include read_document_text, add_document and move_document, whose names match those three actions. All of the work takes place within his LawY matters.